A cloud administrator creates the security group for the gateway VM that her Claude Code runners will connect to. She has written IPv4 rules and wonders who else should be able to reach the machine.

The Claude Code self-hosted Agent Proxy, in public beta, takes connections on its listener, the port that she sets and that the examples give as 8443. Only her runners' network, or a TLS terminator placed in front of the proxy, may connect to it. On a VM, SSH is allowed only from the network she connects from. The one optional addition is the health listener on port 8081, for monitoring, probes, and load balancer health checks.

All other inbound traffic is blocked over both IPv4 and IPv6, so her IPv4 rules need IPv6 counterparts. She should also check that no broad internal rule opens the listener.